Fifty-two finance professionals wrote 15,656 grading criteria, and 12 senior reviewers audited them independently, so that a model's finance research could be judged on more than its final answer. Averaging 17 weighted criteria per task, the rubric looks at research quality, how financial concepts are applied, and how rigorous the analysis is. This grading system belongs to BigFinance Bench, the benchmark built by Rogo.